The `max_tokens` increase for Claude Sonnet 5.6 depends on the workload. Thinking costs time and consumes output tokens, so Messages API code that previously ran without thinking needs added room. At `low` effort the amounts are:

| Use case | Add to `max_tokens` |
| --- | --- |
| Coding, agents, documents | About 16,000 |
| Classifiers | About 1,024 |
| Chat and support | About 1,024 |

Once the resulting limit exceeds 21,333, the SDK requires the response to be streamed.